**Installing tau2-bench behind a private PyPI mirror**

To get tau2-bench past a private PyPI mirror that gates unapproved packages, `TAU_BENCH_SETUP.md` in Anthropic's "Picking the Right Model" workshop suggests a shortcut that applies when the blocked package belongs to an unused extra. Remove that extra's entire block from `pyproject.toml`, then take it out of the `all = [...]` meta-extra. The `voice` extra is the usual culprit, through packages such as `livekit-agents` or `aws-sdk-bedrock-runtime`. Such mirrors are common in corporate environments, and the symptom is a publicly available package being reported with `Because there are no versions of <package>`.